# Decision Guide: Settings, Codes, Keys and Scopes in the Zoom CRC API

Three paths in the Zoom Conference Room Connector (CRC) API do not follow the list, create, get, update and delete pattern of its main resources. This guide matches tasks to those paths, using the CRC reference file in the Zoom plugin from Anthropic's knowledge-work-plugins repository.

**If the task concerns the Cisco/Polycom room account setting,** use `/crc/managed_rooms/account_setting`, the path of the Account tag. Send GET to read the setting (`getCiscoPolycomRoomAccountSetting`) or PATCH to update it (`UpdateCiscoPolycomRoomAccountSetting`).

**If the task needs the participant identifier code,** call `GET /crc/participant_identifier_code`. Its operation ID is `get_participant_identifier_code`, and it is the only operation under the Participant tag.

**If the task involves an API connector's private key,** use `/crc/api_connectors/{connectorId}/private_key`. GET retrieves the key under the operation ID `GetanAPIConnector'sprivatekey`, and PATCH updates it under `UpdateAPIConnectorPrivateKey`.

**If the question is which scopes a call requires,** open that operation's page on the Zoom API Hub before implementation. The plugin's reference does not list scopes. It notes that scope names are set per operation and are frequently granular, so the GET and PATCH operations on one path each need their own lookup.

**If the question is what a path is called,** rely on the CRC reference file, which exists for endpoint discovery and inventory. Its methods and paths are generated from the `paths` object of the official Zoom API Hub.

**If the question is how to orchestrate calls,** turn to the `../examples/` folder. The plugin intends those examples for orchestration patterns and says not to treat them as the canonical source of path names.